**Q:** The same set of scripts ran fine yesterday in Claude Managed Agents and got ended for memory today. Isn't the cap a fixed amount per script?

**A:** It is neither fixed nor per script. With async tools (beta, header `managed-agents-2026-04-01`), the server limits the memory that all of a thread's open scripts use together, counting each script, its data, and its open calls. That limit can be lower while other threads or sessions use a lot of memory, so identical work can pass once and fail later.

Past the limit, the server ends one or more scripts, closes their open calls, and gives the agent an error. A script that gets ended might not be the one that passed the limit.